**Every request in my Claude batch starts with the same long reference text. I turned on prompt caching, but the hit rate is disappointing. Anything to adjust?**

Consider the 1-hour cache duration. Prompt caching lets requests reuse shared context, and a cache hit occurs when a request finds that context still cached. Jobs on Claude's Message Batches API run asynchronously and can take longer than 5 minutes to process, so a short-lived entry may be gone before later requests run. For batches whose requests share context, as yours do, the 1-hour duration can give better cache hit rates. Pre-warming from inside the batch isn't an option, since `max_tokens: 0` returns a validation error there.